Quotes from a moving company depend on distance and truck availability, and its developer wants Claude to look both up while keeping every step visible in their own Python code. A manual loop on the Claude Messages API fits:

```python
def complete_tool_workflow(client, user_query, tools):
    messages = [{"role": "user", "content": user_query}]

    while True:
        response = client.messages.create(
            model="claude-opus-5-6",
            max_tokens=1024,
            messages=messages,
            tools=tools,
        )

        if response.stop_reason == "tool_use":
            tool_results = execute_tools(response.content)
            messages.append({"role": "assistant", "content": response.content})
            messages.append({"role": "user", "content": tool_results})
        else:
            return response
```

The conversation begins with one user message. When `stop_reason` is `tool_use`, Claude is calling a tool, so the developer's own `execute_tools` runs it. The assistant's content is appended first and the results second, as a `user` message. Any other stop reason returns the response.

Async tools, whose calls may still be running at that exit, are not supported. For most use cases the SDK tool runner does the same job in far less code.